**Q: New to administering @Claude here. If I put a GitHub repo in the default sources for a channel, is that enough to let Claude into it?**

It is not enough. Default source repos, which are set on an agent scope such as a channel's, only say which repos are auto-cloned into new @Claude sessions. Listing a repo there does not by itself grant access to it. Access comes from a different setting, the repository permissions on an identity profile, and a repo must be permitted there before it can appear among an agent scope's default source repos. The `config-guide` skill of Anthropic's claude-tag-troubleshoot plugin states this dependency, so the permission has to be in place first.